Months ago, a contributor's proposed change to the Model Context Protocol (MCP) specification was accepted, and she assumes it will appear in the next release with nothing more to do. Acceptance alone does not get it there. For the release targeted for March 30, 2027, the deadline that matters is the soft freeze date, which falls 2.5 months before the release and closes the Core Maintainer review window.

According to the MCP roadmap updated 2026-11-16, a Specification Enhancement Proposal (SEP) that was already accepted stays accepted, but it must be Final and merged by the soft freeze date to be included in the release. She can find the exact milestone dates at https://voting.modelcontextprotocol.io/p/releases/2027-03-30 and the scheduled review meetings at https://voting.modelcontextprotocol.io/p/agenda, then work backward from them.